Marcus manages a plant and reads many engineering write-ups that make him hunt for the conclusion. Others argue for a design with fresh claims that appear nowhere in the scoring. He wants the answer up front and an argument that matches the numbers.

The decision memo written under the trade-study-report skill of Claude for Manufacturing handles both points. Its Recommendation section states the option plainly, in the first line. Its Reasoning section explains why, and the skill requires that explanation to be "grounded in the scored comparison, not restated from scratch." The scored comparison is the table of options and criteria with a ranked weighted total for each option. Since the memo is the document read in the review and defended afterward, Marcus learns the pick from the opening line and can check the argument against that table.